A freelance developer has just pasted a key into a config file and wants to know whether the edit took before launching anything. He would like the check to leave the key itself off the screen.

In the NVIDIA OpenShell sandbox quickstart for Claude Managed Agents (anthropics/claude-quickstarts), the environment key belongs on the `ANTHROPIC_ENVIRONMENT_KEY=` line of `.env`. This command counts matching lines and prints only the count:

```sh
grep -c '^ANTHROPIC_ENVIRONMENT_KEY=.' .env
```

An output of `1` means the key is set. An output of `0` means the line is still commented out or is empty. In that case `./start.sh`, the script that starts the sandbox side, would stop with `set ANTHROPIC_ENVIRONMENT_KEY in .env and uncomment the line`. He got `0`, removed the comment marker he had overlooked, and ran the check again. The quickstart's setup skill uses this check because one of its ground rules is never to print the environment key.